The setup token for a Claude Enterprise MCP tunnel stack on Argo CD isn't required by later syncs. Each full sync still runs the setup component (unless `setup.skip` is `true` or you use your own server certificate), but the component stops making API calls after its first successful run. From then on, syncs work without the token. This behavior applies when the certificates come through a setup token, and a stack that uses your own CA follows different rules.